**Questions and answers: is SuperMe relevant to you?**

*What is it?*
SuperMe is a connector that can be added to Claude from the Claude marketplace. Its listing offers it as a means of asking people who have been there, hearing several perspectives and making better work decisions.

*I am building something and want advice. Does it apply?*
That is the audience SuperMe names first: "builders who need to think it through with people who've done it before."

*I am the one with experience. What does SuperMe claim to offer me?*
SuperMe says it lets your work speak for itself. In its words, it does so by "turning what you know into reputation without self-promotion."

*Can I look for someone specific?*
Yes. The connector supports searching profiles, and it also supports searching work groups. You can direct a question to an individual SuperMe profile as well.

*Can I interact with my own profile?*
Yes. Talking to your own profile is one of the listed uses, alongside searching and asking other profiles.

*Which tools does Claude get from the connector?*
There are ten in total. Four have names about work groups: `work_group_list`, `work_group_create`, `work_group_update` and `work_group_delete`. The people-named pair is `people_search` and `people_profile_read`, and the file-named pair is `file_upload` and `file_read`. The remaining two are `ask` and `ask_read`.